**Q: Python, async. How do I warm Claude's prompt cache without blocking while I wait for user input?**

Run the warming call as a background task, then await it before the real request. The Claude Cookbook's speculative prompt caching recipe does this with the Python SDK's `AsyncAnthropic` client:

```python
import asyncio
import copy
from anthropic import AsyncAnthropic

MODEL = "claude-sonnet-5-5"
DEFAULT_CLIENT_ARGS = {
    "system": "You are an expert systems programmer helping analyze database internals.",
    "max_tokens": 4096,
}

async def sample_one_token(client: AsyncAnthropic, messages: list):
    args = copy.deepcopy(DEFAULT_CLIENT_ARGS)
    args["max_tokens"] = 1
    await client.messages.create(messages=messages, model=MODEL, **args)

client = AsyncAnthropic()
cache_task = asyncio.create_task(sample_one_token(client, [initial_message]))
# ... the user types and submits ...
await cache_task
```

Here `initial_message` is the user message holding the large context marked with `"cache_control": {"type": "ephemeral"}`. `asyncio.create_task` lets the `max_tokens=1` request proceed during typing. After submission, `await cache_task` ensures warming has completed, and only then is the question sent.